Getting `claude-haiku-4-5-20251001` or `claude-opus-4-5-20251101` to reason after tool results takes two ingredients together, and neither is enough alone. One is extended thinking, a deprecated Claude Platform feature. The other is the beta for interleaved thinking, the name for reasoning between tool calls. Claude Haiku 4.5 and Claude Opus 4.5 interleave only under that combination, and the beta header to send is `interleaved-thinking-2025-05-14`.